**Q: My manager wants a total budget before I start iterating on our Claude app's eval. What's the math?**

Use this formula, which covers the baseline run plus every planned round:

```
(N + 1) × R × $X
```

N is the number of rounds, R is the reps (repetitions of each case), and $X is the cost of one pass at one rep. The `+ 1` is the baseline. For example, 8 rounds at 3 reps with a $10 pass gives 9 × 3 × $10 = $270. Add a rough allowance for the analysis turns in each round, where transcripts are read and a change is proposed; that amount is typically small next to the eval itself. Present the total and agree on a spending ceiling.